The current Claude tokenizer was introduced with Claude Opus 4.7. With it, 1M tokens corresponds to roughly 555k words, or about 2.5M Unicode characters. Models that came before this tokenizer fit about 750k words into 1M tokens. The newer figures are the ones to apply when sizing the 1M-token context window of Claude Opus 5.5.